The **Claude Code** category on the Claude for Government **Config** page is not the only place where Claude Code is governed. Settings in other categories apply to it too. **Scheduled tasks**, under Product availability, is one: turning it off also turns off scheduling in Claude Code, such as `/loop`. **Member-added connectors**, under Integrations, is another: it sets which other connectors members can use in Claude Code.